**Q: Has anyone quantified how much extra background material in a prompt pays off in what the model produces?**

Anthropic's 2025 Economic Index put a number on it. Across tasks, it found a stable relationship: every 1% increase in input context length was associated with a 0.38% increase in output quality and length. Input context is the information supplied to the model for a task. The Index also found that complex tasks required disproportionately more context to execute well. The figure is stated as an association, and it comes from an analysis of over 3.5 million anonymized Claude conversations. The 2026 State of AI Agents Report cites it under the heading "Context is the real bottleneck."